**How long after a customer-owned storage bucket breaks should I expect Anthropic's webhook? I need numbers for our alerting doc.**

Plan for a day or more. Anthropic checks the bucket once a day, and only that check starts the storage events in organization webhooks (beta, Claude API). The delays are measured from the check, not from the change in your bucket:

| Event | Usual arrival |
| --- | --- |
| `external_storage.failed` | About 15 minutes after the check that fails |
| `external_storage.recovered` | Within minutes of the next daily check that passes |

While the bucket keeps failing, later checks don't send `external_storage.failed` again. Note in your doc that silence after the first event doesn't mean the bucket is fixed.